The log's signature is on a checkpoint in your storage, yet the log cannot show that its current state extends what that checkpoint committed to. For the beta Access Transparency transparency log, this is not to be written off as a badly formed Compliance API request or another mistake in usage. An append-only log that once signed a checkpoint for you and can no longer prove consistency with it has produced a verification failure.